**Q: How is the output step of Anthropic's k12-lesson-plan-creation skill organized?**

The `k12-lesson-plan-creation` skill, published in the anthropics/k12-teacher-skills repository, calls this Step 5, Output, and has Claude do it in one turn. It has four parts:

- **5a:** read the reference files and write the common JSON, a file named `lesson.json`.
- **5b:** make every document in that same turn.
- **5c:** close with a satisfaction ask and iteration options, on every output turn.
- **5d:** handle revisions so that after one change, every document stays in sync.

Step 5 runs immediately when the teacher chose the full packet. If the teacher asked for a quick draft first, it runs in the turn the draft is approved.